**Briefing: Anthropic's "Claude Code: Foundations" webinar**

**What it is.** "Claude Code: Foundations" is a webinar from Anthropic, listed with multiple dates, for people who are new to Claude Code. Its listing opens with the line "New to Claude Code? You're in the right place."

**Who leads it.** Anthropic's Claude Code specialist team presents the session as a hands-on introduction. It lasts one hour, and live demos run throughout against a real service.

**The product.** Anthropic's description of the webinar calls Claude Code "the agentic coding tool that lives in your terminal and your repo." The repo is the code repository that the user points the tool at.

**The plan for the hour.** The team sets out three things to do within the hour:

1. Go from a cold install to a fixed bug.
2. Teach Claude the rules of the user's codebase.
3. Show how teams scale a single agent into a fleet.

These three stages match the three headings in the webinar's list of learning goals: what Claude Code is and how to hand it a first task, how to teach Claude Code the way a codebase works, and how to scale from one agent to a fleet.

**Beyond the repo.** The third stage includes connecting Claude Code to systems that a team already has. According to the webinar page, that connection is made via MCP, and the page gives Jira, GitHub and internal databases as its examples.